Claude Code's GitLab merge request badge (`MR !N` in the footer) has three requirements:

- Claude Code v2.1.234 or later
- A repository remote pointing at gitlab.com or a self-managed GitLab instance
- The `glab` CLI on your `PATH`, authenticated with `glab auth login`

Token environment variables for `glab`, such as `GITLAB_TOKEN`, are ignored for the status check, so an exported token alone gives no badge. Claude Code looks for `glab` and its login once per session; restart it after installing `glab` or logging in.